Sofia is midway through rebranding her tutoring agency, and her website still wears the old teal. She does not want that color appearing on everything Claude produces for her.

It takes her approval first. The onboarding skill of Anthropic's Small Business plugin, smb-onboard, gives Claude the rule "Apply only on a yes." Claude is told to show the colors and font it found in the same message as the business summary, and to wire them into the welcome artifact's tokens, the style values defined per `shared/artifact-style.md`, only if the owner confirms. The choice reaches beyond one document, because brand colors feed the welcome artifact and every artifact after it. If Sofia does not confirm when the summary mentions teal, the color is not applied.